Nothing on the admin screen matches the migration ticket that a developer at a dental-supply marketplace was assigned. The company's link from claude.ai to its order system dates from Anthropic's early trial and still answers questions, yet its page in **Organization settings > Tunnels** carries no **Beta** label of any kind.

The link is a research preview MCP tunnel, and the missing label has a specific meaning in Claude Enterprise. An organization with access to MCP tunnels sees a **Beta** badge or a **Beta token** on such a tunnel's page. Seeing neither means that the organization lacks access, since research preview access doesn't carry over.

The developer's next move is to ask the company's Anthropic account team for access to MCP tunnels, and then to check the page again. The research preview tunnel keeps working during the wait.